`google-github-actions/auth@v2` handles OIDC authentication to Google Cloud in the Vertex AI examples of the Claude Code Base Action README. It is placed in a step ahead of the step that runs Claude Code. Two inputs are set, both from GitHub secrets: `workload_identity_provider` reads `GCP_WORKLOAD_IDENTITY_PROVIDER`, and `service_account` reads `GCP_SERVICE_ACCOUNT`.

```yaml
- name: Authenticate to Google Cloud
  uses: google-github-actions/auth@v2
  with:
    workload_identity_provider: ${{ secrets.GCP_WORKLOAD_IDENTITY_PROVIDER }}
    service_account: ${{ secrets.GCP_SERVICE_ACCOUNT }}
```